**Q: Our integration logs `id` from the response after deleting a memory. A teammate flagged it in review. Why? It works fine.**

Your teammate is pointing at a deprecation. The Claude API's Delete a Memory endpoint (beta) returns a `BetaManagedAgentsDeletedMemory` object, and its `id` field is deprecated in favor of `memory_id`. Both fields are strings holding the same thing, the `mem_...` ID of the deleted memory, so switching your logging to `memory_id` records the same value.

The response still includes `id` alongside `memory_id` and `type: "memory_deleted"`, which explains why your code works. `memory_id` is the field to use.